Check three things before trying to create an app for signing in with Claude, which is in beta. You must hold the Admin role in the organization. The organization must be on `api.anthropic.com`, the first-party Claude API, so using Claude purely through a cloud platform means setting up a separate Claude API organization for the app. Finally, claude.ai organizations don't qualify: what you need is a Claude Console organization.